# Code review: a setup script for a Claude Code plugin marketplace

The script under review prepares a Bash shell for Claude Code and adds a marketplace, the catalog that plugins are installed from. The marketplace sits in a large monorepo, and the author plans to run the script on laptops and inside fully offline containers.

```bash
export CLAUDE_CODE_PLUGIN_GIT_TIMEOUT_MS=300
export CLAUDE_CODE_PLUGIN_KEEP_MARKETPLACE_ON_FAILURE=1
claude plugin marketplace add <source>
```

**Line 1: wrong unit.** `CLAUDE_CODE_PLUGIN_GIT_TIMEOUT_MS` is measured in milliseconds. To raise the 120-second default to five minutes, write `300000`. Setting it in the shell that runs the add is correct.

**Line 2: fine for laptops, with a condition.** When the background check can't reach the git host, this variable makes Claude Code skip the re-clone and keep the existing checkout. The skip applies only if that checkout already contains `.claude-plugin/marketplace.json`. A missing or partially cloned marketplace still gets the clone attempt, so each laptop must add the marketplace once while online.

**Line 3: limit the checkout.** Because this is a monorepo, pass `--sparse` with the directories to check out.

**Containers: use a different mechanism.** A fully offline container has no earlier checkout for line 2 to preserve. Pre-populate the plugins directory at image build time with `CLAUDE_CODE_PLUGIN_SEED_DIR` instead.

Suggested laptop version, run once while online:

```bash
export CLAUDE_CODE_PLUGIN_GIT_TIMEOUT_MS=300000
export CLAUDE_CODE_PLUGIN_KEEP_MARKETPLACE_ON_FAILURE=1
claude plugin marketplace add <source> --sparse <paths>
```